**Q: My Python MCP tools just fetch data from an external API and change nothing. Can I signal that, so users aren't asked to confirm every single call?**

You can signal it with tool annotations, which are hints that a Model Context Protocol (MCP) server gives to the host application. In the Python MCP SDK (2.4.0 or higher), the weather tutorial shares one set between its two tools:

```python
from mcp.types import ToolAnnotations

WEATHER_TOOL_ANNOTATIONS = ToolAnnotations(
    read_only_hint=True,
    destructive_hint=False,
    idempotent_hint=True,
    open_world_hint=True,
)
```

These tell a host that the tools only read data and that the data comes from an outside service. A host can then, for example, run them without asking the user to confirm each call. Annotations are hints, not guarantees, and a host should rely on them only for servers it trusts.